P-AWS, short for Claude Platform on AWS, is run by Anthropic and keeps same-day feature parity with the first-party Claude API. It should not be confused with Amazon Bedrock, which belongs with Google Cloud Vertex AI and Microsoft Foundry in the group of third-party platforms. The difference shows up in individual features: the `inference_geo` data residency setting is GA on P-AWS and on the first-party API, while none of the three third-party platforms supports it.